**Uncommitted work is lost when seeding the desk**

Anyone with uncommitted code edits inside `research-desk` loses them during presenter prep, because the stubs are restored with `git checkout HEAD -- .` and `git clean -fd src`, limited to that directory. Gitignored items are spared, which keeps `desk.json` and `outputs/` intact. The same step wipes the workshop coach's progress file and empties `head_session_id`, so the chat shown to the room opens as a new conversation. All of this happens, alongside the ticker analysis, when running the seed script of Anthropic's Research Desk workshop for Claude Managed Agents:

```bash
npm run seed -- NVDA AMD --reset
```